**Who decides whether stored Claude API data trains a model?**

The customer does. Suppose an application starts using a Claude API feature that necessarily holds some data on Anthropic's side. Holding that data does not make it training material. Before any of it could go toward model training, Anthropic needs one thing from the customer: express permission. Absent that permission, the retained data is never used for training.